**Q: Where in the response do I find the exact reason a Claude Tag Create Bundle call failed? The status alone isn't telling me much.**

Read `error.details.error_code` in the response body. The beta endpoint `POST /v1/organizations/claude_tag/bundles` puts its specific codes there, for example `bundle_limit_exceeded` with status 400 or `api_key_scope_missing` with status 403. Several codes share each status, so the code is what separates one cause from another.

Those codes aren't the full set of possible failures, because the endpoint can also return the Claude API's general HTTP errors. Give your handler a fallback for those. After a 5xx error or a timeout, wait briefly and list the Bundles before resending, since a repeated request creates a second Bundle.